Mei's habit is one terminal per package. To change a shared date helper, she opens Claude Code in `packages/shared/` and edits it, starts a second session for the API callers, then a third for the web callers. In review, a teammate notices that the API and web code handle the new return value differently.

Splitting the work made Claude derive its choices again for each package. For a change that spans packages, Mei should give Claude Code the shared edit and its call sites together in one session, which keeps the decisions behind each edit consistent. One prompt can cover it: "Change the date helper in `packages/shared/` and update every caller in `packages/api/` and `packages/web/`." If she starts from a package directory, `--add-dir` lets the same session read and edit a sibling package.